A technical writer on Ubuntu hands Claude Code long restructuring jobs and then goes to answer email. His workaround is a kitchen timer, which often rings too early or long after Claude has stopped.

He can replace the timer with a Claude Code hook, which is a user-defined shell command triggered by an event. The `Notification` event has a matcher named `idle_prompt`. In a terminal or background session, it fires when Claude finished responding about 60 seconds ago and he hasn't typed since. If he types within that minute, the condition isn't met.

The entry belongs in `~/.claude/settings.json`:

```json
{
  "hooks": {
    "Notification": [
      {
        "matcher": "idle_prompt",
        "hooks": [{ "type": "command", "command": "notify-send 'Claude Code' 'Claude Code needs your attention'" }]
      }
    ]
  }
}
```

`notify-send` needs a desktop notification daemon, which headless servers, SSH sessions, and most containers lack. Typing `/hooks` at the Claude Code prompt shows the new hook under `Notification`.